Claude Sonnet 5 (`claude-sonnet-5`) and Claude Haiku 5.5 (`claude-haiku-5-5`) cover exactly the same ground as advisors. In the Claude API's advisor tool, a beta feature, an advisor reads the conversation and returns guidance to the executor, the model that generates the bulk of the output. Each of these two models can advise five executors:

- Claude Haiku 5.5
- Claude Sonnet 5
- Claude Opus 4.6
- Claude Sonnet 4.6
- Claude Haiku 4.5

Neither one is a supported advisor for any other listed executor, such as Claude Sonnet 5.5 or Claude Opus 4.7.